**Our self-hosted Claude Managed Agents server sits on an internal hostname. Is plain HTTP good enough for the console there?**

It isn't. With plain HTTP, signing in to the console of a self-hosted Claude Managed Agents server works at just two addresses: `localhost` and `127.0.0.1`. An internal hostname is neither, so the console has to be served over HTTPS for people to log in.

To get HTTPS, place a proxy that terminates TLS in front of port 8400. The resulting HTTPS address, such as `https://cma.example.com/`, is the one that you add in your identity provider as a redirect URI and the one that people open in their browsers.